**Worked example: who can read one tool call at each stage of a Claude Enterprise MCP tunnel**

Dana, a member of an organization on Claude Enterprise, asks Claude to look up an order. The lookup tool lives on an MCP server inside the company network, which Claude reaches through an MCP tunnel.

**Stage 1: Dana's app and Anthropic.** The tool arguments and the result pass through Anthropic's content delivery network (CDN), as any Claude request or response does. The CDN can read them here. It can likewise read credentials that the company sends to Anthropic, for instance the MCP server's token or an OAuth client secret.

**Stage 2: Anthropic to the company's proxy.** The request crosses the CDN and arrives over the tunnel client's connection, an outbound TLS link authenticated by a connect token. Clients with no valid token get none of the tunnel's requests. A TLS session from Anthropic to the proxy encrypts the request, so a CDN that does nothing but forward or log this hop sees neither the request nor the credentials in it.

Suppose a thief holds the connect token and nothing more. The thief can pull Dana's request over to their own tunnel client, and her lookup can fail, but the contents stay unreadable. Adding a setup token changes the outcome, since the thief could then add their own certificate authority (CA). The company revoked its setup token after setup, a step that applies on both Helm and Docker Compose.

**Stage 3: proxy to MCP server.** The proxy decrypts the request and forwards it along a route. On an `http://` route the order lookup crosses the internal network unencrypted. An `https://` route encrypts it and needs a CA setting in the proxy settings.